Three telephone calls where possible, plus a certified letter to the last known mailing address if necessary (or local equivalent methods), illustrate the effort an investigator or designee makes to reach a missing trial participant before declaring the person lost to follow-up. Each contact attempt should be recorded in the participant's medical record or study file. Someone who still cannot be reached counts as withdrawn, and the primary reason is lost to follow-up. The procedure is example text, meant to be customized, in Section 7.3 of the FDA clinical protocol template that comes with the clinical-trial-protocol skill in the anthropics/healthcare GitHub repository.